**Crustdata for Claude is just a sales tool, isn't it? I recruit, so I assumed it wouldn't help me.**

That assumption is mistaken, because recruiting and candidate sourcing are among the stated uses of the Crustdata plugin for Claude. It finds candidates by title, skills, work history, education and location. Alumni search is included as well, covering people who came from a particular company or a particular school. For tracking movement between employers, the plugin shows who joined a company, who left it and where those who left went.